A retired engineer can no longer get into her Claude account, yet she wants a copy of her data. The instructions she remembers begin with logging in, which is the very thing she cannot do. The Claude Help Center has a route for people who are locked out.

1. Click the message icon in the lower right corner of the Help Center.
2. Start a conversation.
3. Select "I can't login."

Through this route, Anthropic can still help someone without account access with three things: account deletion, data exports and subscription support. Her request is a data export, so it fits. For subscription support tasks such as a cancellation, the team will need to validate details about the account and the payment method used.